Priya has just started as an administrative assistant at a real estate team. Her first week involves entering new deals, logging offers from buyers, adding people to the system, and clearing out entries made by mistake. She asks which of those records can be made or removed from Claude.

The BoldTrail BackOffice plugin in the Claude marketplace lists tools for both directions. For transactions, the listing shows `create_transaction`, `create_incoming_transaction` and `delete_transaction`. Buyer offers have a matching pair, `create_buyer_offer` and `delete_buyer_offer`. Contacts do too, with `create_contact` and `delete_contact`. The listing also includes `create_user`.

Sorted by Priya's chores, the names read this way:

```
New deals:     create_transaction, create_incoming_transaction
Buyer offers:  create_buyer_offer
People:        create_contact, create_user
Cleanup:       delete_transaction, delete_buyer_offer, delete_contact
```